A code review of C# streaming logic for the Claude API may turn up a check for the message's stop event spelled with the word `Message` in the method name. That spelling, `TryPickMessageStop`, is a mistake: the SDK's `RawMessageStreamEvent` type does not define it. The fix is to remove the prefix.

```csharp
// Wrong, no such method: streamEvent.TryPickMessageStop(...)
if (streamEvent.TryPickStop(out var stop))
{
    // handle the stop event
}
```

The method that the SDK provides for this check is `TryPickStop`.